`metadata_only` is a value of `content_mode`, one of the OpenTelemetry trace settings in the `anthropic` SDK. In this mode, spans for Claude requests carry identifiers, timing, token counts, and the names and descriptions of your tools and agents. Prompts and responses are not recorded. A Python client created as `anthropic.Anthropic()` with no tracing arguments reports this mode in `client.open_telemetry`. The SDK's tracing is in beta, so span names and attributes can change between versions.